**`Exec format error` from Claude Code in WSL**

`cannot execute binary file: Exec format error`, printed when running `claude` in WSL, means the distribution is on WSL1 and has hit a known regression in Claude Code's native binary. The binary's program headers changed in a way that WSL1's loader can't handle. GitHub issue #38788 in anthropics/claude-code tracks it. Converting the distribution to WSL2 is the cleanest fix. Run this from PowerShell, with your distribution's name in place of `<DistroName>`:

```powershell
wsl --set-version <DistroName> 2
```